Workflow and Integrations are two sections of the practice profile kept by the privacy-legal plugin in Anthropic's claude-for-legal repository. Workflow covers the intake path, matter workspaces and the sweep cadence of policy-monitor, which watches practice against the commitments in the user's privacy notice. Integrations covers the status of document storage, the privacy tool and Slack, along with fallbacks. Both appear in the map of settings that `/privacy-legal:customize` has Claude show.